A managing partner wants AI help with routine work across an advisor's day, but his firm has its own service model and a particular way of writing to clients. He worries that a packaged tool would force a generic process on his team.

The Claude for Financial Advisors plugin from Anthropic includes eight skills, which use connected information to help with specific tasks: Advisor onboarding, Alternative investments brief, Compliance and AI policy, Estate and tax brief, Portfolio rebalance review, Post-meeting notes and follow-up, Pre-meeting prep, and Prospect intake. Each supports a specific moment in an advisor's day and routes to tools the firm already uses.

He has two paths. The firm can adopt the skills as is from Anthropic's Claude for financial advisors skill repository, or it can adapt them to its own workflows, service model and house style.